**I'm using the Anthropic Go SDK and can't find a `New` method for giving one RBAC group its own Claude Code managed settings. Am I looking in the wrong place?**

You may be in the right place, because that method doesn't exist. In the Anthropic Go SDK (anthropic-sdk-go), Claude Code managed settings for individual RBAC (role-based access control) groups belong to the beta service `client.Beta.Organization.ClaudeCode.ManagedSettings.RBACGroups`. It offers exactly four methods:

- `Get` reads the settings of one group.
- `List` pages through summaries.
- `Delete` sends a DELETE request for one group's settings.
- `Set` writes the settings of one group.

Neither `New` nor `Update` is defined on this service. To write settings for a group, call `RBACGroups.Set` with the group's ID.